To obtain a service in the Zoom Contact Center Android SDK, an app turns to the group of methods labeled "service factory" in the Android Reference Map of the partner-built Zoom plugin for Claude, kept in anthropics/knowledge-work-plugins. The group has four members, named for chat, video, ZVA and scheduled callback:

```
getZoomCCChatService()
getZoomCCVideoService()
getZoomCCZVAService()
getZoomCCScheduledCallbackService()
```